**Which everyday Claude Enterprise chat activities are BAA-eligible**

Once a Claude Enterprise Primary Owner has activated HIPAA compliance and accepted Anthropic's Business Associate Agreement (BAA), members can chat, talk to Claude, search the web and run research within the agreement. Those activities map to the features named Chat, Voice, Web search and Research. Making files and running code is eligible too, except for anything involving network access or external sites; that partly eligible feature is File creation & code execution.